**Connection blocked although the connector host is allowed**

An administrator can put `microsoft365.mcp.claude.com` on the allowed list and still find that Claude Desktop on 3P is blocked from the Anthropic-hosted remote Microsoft 365 connector. One possible cause is application-level filtering, where a firewall or secure web gateway identifies what kind of traffic a connection carries and blocks it even though the destination is permitted. On networks with such equipment, the administrator also allows Model Context Protocol (MCP) traffic to the host of the connector service.